**Troubleshooting: an MCP client never receives sampling requests with tools**

*Applies to:* Model Context Protocol (MCP) version `2026-07-28`, in which Sampling (servers requesting LLM generations through the client) is deprecated but still specified.

*Symptom:* The client handles plain sampling, yet a server that normally supplies tools for the LLM never sends it a tool-enabled request.

*Background:* A server enables tool use by adding a `tools` array, and optionally a `toolChoice` configuration, to its sampling request. The client's LLM can then call those tools, receive results and carry on the conversation within a single sampling request flow. Servers MUST NOT send such a request to a client that has not declared `sampling.tools`, so a compliant server holds back when the declaration is absent.

*Check 1: the declaration is too basic.* An empty `"sampling": {}` signals basic sampling only. A client MUST declare tool support to receive tool-enabled requests:

```json
{
  "_meta": {
    "io.modelcontextprotocol/clientCapabilities": {
      "sampling": {
        "tools": {}
      }
    }
  }
}
```

*Check 2: the wrong sub-capability is set.* `"sampling": {"context": {}}` declares context inclusion support, which is deprecated and separate from tool use.

*Check 3: the declaration is missing from some requests.* Clients that support sampling MUST put the `sampling` capability in `_meta.io.modelcontextprotocol/clientCapabilities` on each request. Inspect the specific request during which the server was expected to sample, and confirm that it carries the capability with `tools` nested inside.